X.509-SVIDs are not accepted by Anthropic's Workload Identity Federation (WIF). Of the SPIFFE credential formats, WIF takes only the JWT-SVID, which is the workload's SPIFFE identity in the form of a signed JSON Web Token. Having JWT-SVIDs available to each workload that calls the Claude API is therefore a prerequisite for SPIFFE federation, whether the issuer is SPIRE (the open-source reference implementation) or another SPIFFE-conformant product.